**I usually collect my charts at the end of each chapter so the text reads cleanly. I assume the initiating-coverage skill lays out reports the same way?**

It does the opposite. Task 5 (Report Assembly) of the initiating-coverage skill, from Anthropic's equity-research plugin, names charts grouped at the end of sections as a layout for Claude to avoid. Two other layouts are on that list: a full page with only one chart, and multiple pages of pure text. The skill calls for 60-80% page density, with both text and visuals on every page and a chart every 200-300 words of text. Its sample good page alternates 200-word paragraphs with an embedded chart or table.